A Claude Tag Slack channel may store a setting itself or inherit it, so a value can originate at different settings levels, for example the channel or the workspace. The Anthropic Terraform provider reports that origin for `enabled`, `environment_id`, `guest_policy`, `instructions`, `model` and `reply_mode`. The report appears in the `sources` attribute of the `anthropic_beta_claude_tag_slack_channel` resource, which can be read but not set in a configuration.